**Stopping conditions for an eval hill-climb**

The `/claude-api hillclimb` workflow, which improves a Claude app through repeated runs of a fixed eval, offers three stopping conditions. "Until plateau", the recommended one, continues until progress flattens or a guardrail metric regresses outside noise, then reports. "One round at a time" proposes, runs, reports and asks again. "N rounds" runs a number the user types, reports and asks whether to continue. The selection doubles as the check-in cadence, and between check-ins the loop runs autonomously.